Two engineers at a film festival's submissions platform disagree over a pull request comment. Their agent farms out hundreds of synopses to helper agents for summarizing. One engineer believes that only the calls that run conversations carry special data terms, and that the setup calls are treated separately.

The data-handling terms for dynamic workflows, the Claude Managed Agents beta feature that lets an agent write a program to run many agents, apply to three endpoints:

```text
/v1/agents
/v1/sessions
/v1/environments
```

All three have the same status. They are not eligible for HIPAA, which holds for every Managed Agents sub-feature. They are also not eligible for zero data retention (ZDR), with an exception only for self-hosted Managed Agents under Legacy ZDR. The comment should therefore describe `/v1/agents` and `/v1/environments` in the same terms as `/v1/sessions`, with no separate category for setup calls.